Someone who wants to search, summarize, create or update projects, tasks, workspaces, planning records and approvals directly from Claude can find a plugin for that work in the Claude marketplace on claude.com. The plugin is Adobe Workfront, and its listing sums up the scope in one line: "Manage planning, projects, tasks, and approvals".